At a small brewery, Claude works through weekly supply orders with a stock-count tool and an ordering tool. The owner's rule is simple: when the stock count fails, the whole run ends and a person takes a look.

By default, the Claude SDK's tool runner (a beta helper that automates the tool-calling loop) passes tool errors back to Claude and carries on. To change that, fetch the tool results inside the loop, before the runner sends them. When a message's `stop_reason` is `tool_use`, make this call:

- Python: `runner.generate_tool_call_response()`
- TypeScript: `await runner.generateToolResponse()`

Then look through the returned blocks for `is_error`. Two responses are open to you on finding one. Raising an exception in Python, or throwing in TypeScript, ends the loop, which suits the brewery's rule. Logging the error and continuing leaves Claude to handle the failure.